**Nested skill loading under `~/.claude/plugins`**

Nested skill loading in Claude Code was changed in version 2.1.321. The change concerns `.claude/skills` folders that sit inside `~/.claude/plugins`. Those folders no longer load when Claude works on files there. The changelog entry names only this location, so it describes `.claude/skills` folders found within the `~/.claude/plugins` directory.